**Someone told me that `anthropic.files.upload` in Ruby takes nothing but a string of file contents. True?**

That's one option of several. File upload parameters in the Anthropic Ruby SDK accept:

- raw contents, such as the result of `File.read("/path/to/file")`
- a `Pathname`
- a `StringIO`
- an `Anthropic::FilePart`, which sets the file name, the content type, or both
- a raw `IO` descriptor

The last one has a cost. Passing a raw `IO` disables retries for the upload. The library has no way to determine whether the descriptor is a file or a pipe, and a pipe cannot be rewound to send the data again. For a file on disk, a `Pathname` avoids that problem.